**Glossary: lifecycle terms on Claude Platform, with examples**

**Deprecated model.** A Claude model that still functions but is no longer recommended. Anthropic names a replacement for it and assigns a retirement date.

**Deprecation notice.** Anthropic's announcement to developers that a model they use will retire. One notice can cover several model families. On September 4, 2024, a single notice went to developers using Claude 1 and Claude Instant, and both families were given the same retirement date, November 6, 2024.

**Retired model.** A model that can no longer be used, so requests to it fail. On the Claude API, the Messages API answers with a 404 `not_found_error`. All four Claude 1 versions are examples: `claude-1.0`, `claude-1.1`, `claude-1.2` and `claude-1.3` were retired on November 6, 2024, following that September 4 announcement.

**Recommended replacement.** What Anthropic suggests using in place of the deprecated item. For each of the four Claude 1 IDs, it is `claude-haiku-4-5-20251001`.

**Deprecated parameter.** A Claude API request parameter that Anthropic has deprecated because it no longer applies to current models, something that happens occasionally. Two things can follow. A new model can refuse the parameter, or a new API version can take it away for every model.

**Removed parameter.** A parameter that an API version has eliminated. `temperature`, `top_p` and `top_k` are listed together as removed in API version `2026-10-21`. Their error behavior is the same: a 400 error under that version, and under earlier versions a 400 error for non-default values on Claude 4.7 and later models and Claude Mythos Preview. Their recommended replacement is also the same: omit them and use prompting.